**Architecture decision record: credentials for a ticket-tagging service on Google Cloud**

**Context.** The service runs on a Google Cloud server and calls the Claude API with an SDK, under an organization in the Claude Console (`platform.claude.com`). This record doesn't cover Claude Models on Google Cloud, which uses that platform's own credentials.

**Options.** The team compared a Developer API key with Workload Identity Federation (WIF). WIF is the method for code in CI, on a server, or in a cluster, and it lets that code call the API with short-lived tokens.

**Deciding test.** WIF can't work without an identity provider, which is a service that gives a workload a signed token stating what the workload is. Many platforms call these OIDC tokens. Google Cloud issues them, as do AWS, Kubernetes, and GitHub Actions. Our host passes the test. Had it offered the code no such token, the choice would have been a Developer API key.

**Decision.** The service uses WIF.

**Consequences.**

1. An organization admin does the setup in the Claude Console. Each identity provider has its own setup guide, so the admin follows the one for ours.
2. The deployment must not define `ANTHROPIC_API_KEY`. Whenever that environment variable is set, the Claude SDK and the `ant` CLI use it and never look for WIF or a CLI sign-in.
3. The service's code must not pass another credential to the SDK, since a credential passed in code ranks ahead of even that variable.
4. If the service later moves to a host that supplies no signed workload token, this decision is reopened, and the service falls back to a Developer API key.